**`/logout` and `claude auth logout`**

`/logout` and `claude auth logout` are the terminal commands for signing out of Claude Code, Anthropic's agentic coding tool. Version 2.1.326 improved both in two ways. They now retry revoking the login, and if the server doesn't confirm the revocation, they tell the user where the login can be revoked.